A help desk technician at a university press gets a ticket from an editor who says that one of her chats with Claude seems to be set up differently than before. The technician wants to confirm whether its settings were changed.

The Compliance API activity feed includes `claude_chat_settings_updated`, which records that a user updated the settings for a conversation. The conversation is identified by `claude_chat_id`, a tagged ID like "claude_chat_01HX...".

```
GET /v1/compliance/activities?activity_types[]=claude_chat_settings_updated
```

The technician scans the results for the editor's `claude_chat_id` and reads `actor` and the optional `created_at` on any match. If the chat belongs to a project, the optional `claude_project_id` field gives that project's ID. A page can contain fewer than `limit` activities while `has_more` is `true`, so the search continues until `has_more` is `false`.